When Anthropic personnel look at your content while investigating an incident that affects your organization, the Access Transparency event on the Claude Platform Compliance API Activity Feed carries the `reason_code` value `incident_response`. When they look at it in the course of a safety or usage-policy investigation, the value is `safety_review`. Of the four codes in the closed set, these two are the ones defined in terms of viewed content.